**The `connection_id` response field**

`connection_id` identifies a `billing:attribution` connection, the link that lets an app bill a customer's Claude organization through Claude Platform OAuth (beta). Its value looks like `ocon_01HV9Z`. The token endpoint returns it only for the `authorization_code` grant, when the app exchanges the code from the callback. Responses to the `refresh_token` grant don't include it.